**Why did a subagent's command get backgrounded before its timeout in Claude Code?**

*Q: I was working interactively in Claude Code, with a background subagent running a slow build under a ten-minute timeout. At the three-minute mark it was moved to the background anyway. Bug?*

No, that is expected behavior. In an interactive Claude Code session, a command that a background subagent is running in the foreground can be moved to the background after 3 minutes, without waiting for its timeout. The result then includes this line:

```
Command was moved to the background (ID: <id>) after running for 180s
```

The early move is specific to background subagents in interactive sessions. You can find the task, or stop it, with `/tasks`.